**Q: Minimum params for an MCP sampling request? And what else can go in there?**

Two fields are required in `CreateMessageRequestParams`, the params object of the Model Context Protocol's `sampling/createMessage` request (a server asking the client to sample an LLM): `messages`, an array of `SamplingMessage`, and `maxTokens`, a number. The other eight fields are optional. In specification version 2026-07-28 the type is:

```ts
interface CreateMessageRequestParams {
  messages: SamplingMessage[];
  modelPreferences?: ModelPreferences;
  systemPrompt?: string;
  includeContext?: "none" | "thisServer" | "allServers";
  temperature?: number;
  maxTokens: number;
  stopSequences?: string[];
  metadata?: JSONObject;
  tools?: Tool[];
  toolChoice?: ToolChoice;
}
```

Sending `tools` or `toolChoice` requires the client to have declared `ClientCapabilities.sampling.tools`; otherwise the client MUST return an error. The whole type is deprecated as of 2026-07-28 (SEP-2577) and remains in the specification for at least twelve months.